**Profile is linked, still getting `linked_billing_required`**

*Our org is limited to billing customers. The request bills a linked user profile and is refused anyway. What did I miss?*

Check the profile's `access_type`. A user profile is the record in your organization that represents a customer in Linked billing, the Claude Platform OAuth beta for billing Claude API requests to a customer's Claude organization. When Anthropic has limited your organization to billing customers, meaning that every model request must bill a linked profile, only profiles with `access_type` of `passthrough` are billable.

A request that bills a profile whose `access_type` is `application` gets `linked_billing_required`, the same error returned for model requests that bill no profile.